A project manager named Adaeze has to explain to a client what will happen between "we agreed on the feature" and "the feature is finished." Her engineers use a guided plugin, and she needs its steps in order so she can describe them accurately.

The plugin is Feature Dev, listed in the Claude marketplace, and its workflow has seven phases:

1. Discovery
2. Codebase exploration
3. Clarifying questions
4. Architecture design
5. Implementation
6. Quality review
7. Final summary

Implementation is the fifth step, not the first, because Feature Dev is designed to understand the code, settle the requirements and plan the design before building. Adaeze can also tell the client that the work closes with a review and then a summary. An engineer begins the sequence by running `/feature-dev`.